**Are keep-alives the free alternative to a longer TTL?**

*I've been avoiding the longer cache duration on the Claude API because of cost. My plan is to use keep-alives to hold the prompt cache warm over lunch breaks instead, since I assume those cost nothing.*

Keep-alives are billed too. Prompt caching has three tools for the same gap, which is the first request after a quiet spell: pre-warming the cache, choosing a longer cache duration (the TTL, or time to live), and sending keep-alives. None of the three is free.

Treat them as competing answers to one problem. For each, write down what it costs next to the seconds it saves on that post-lunch request, using current prices and durations, and choose from that comparison.